**When Claude Desktop stops silently at Windows sign-in**

Another program that keeps using a file Claude needs can halt Claude Desktop on Windows as it launches, a behavior that arrived with v5.1231.0 on 2026-11-10. At sign-in, where Windows starts the app, nothing appears on screen to explain the stop. In other launches the app can report it as "Claude could not start". Restarting the computer or closing other programs, followed by opening Claude once more, is the fix in both cases.